Keeping costs low without compromising quality was a benefit that Anthropic's case study reported for Sourcegraph, the maker of the AI coding assistant Cody. The case study tied it to a set of models tuned for different levels of speed and intelligence, with each model excelling at different functions inside Cody. Those models were the Claude 3 family: Haiku, Sonnet and Opus.